**Changing what Claude can do versus how it works in Slack**

When Claude in a Slack channel can't reach a system or doesn't know how to use a tool, the gap is in its capabilities, which Claude Tag controls through connectors and plugins. When Claude can do the job but formats the result in the wrong style or ignores a team convention, the thing to adjust is custom instructions or channel memory. Connectors, plugins and skills, custom instructions, and channel memory together make up the four layers that determine Claude Tag's behavior.